**Q: Is there a way to let Claude Code call an API from a cloud session without Claude actually seeing my API key?**

Yes. Anthropic's changelog announced a feature called network secrets for Claude Code that does this. You store the API key or token as a network secret on a Claude Code cloud environment. After that, Claude can call the API from any session in that environment and use the key, but it never sees the key's value. The secret is saved on the environment, so it applies to every session that runs there.